The test suite for a comedy-club ticketing chatbot includes a case named "duplicate link rejected at start". It sends an already-connected customer into the approval flow and expects the opening request to fail. The request succeeds every time.

The test expects something that linked billing (beta on Claude Platform) doesn't do. The pushed authorization request, which the app creates before sending a person to approve, succeeds even when a conflict exists, so `user_profile_already_linked` can't be caught early. The suite needs two later cases instead:

- **Redirect URI:** if the person returns to the app, the redirect carries `error=user_profile_already_linked` and the app's `state` value.
- **Token endpoint:** the code exchange returns the error if the conflicting connection was made after the approval.

Both paths should end with the attempt marked as not linked, since no connection is made in either.